Brand Voice is a plugin for Claude Cowork, the product in which a user sets a goal and Claude delivers finished work. Tribe AI (tribe.ai) made the plugin, and its README describes it as "Built as a Cowork launch partner." Its files are kept in the `partner-built/brand-voice` folder of Anthropic's GitHub repository anthropics/knowledge-work-plugins.